**Q: I'll be the attorney reading these, so I'd like to know the layout. How is the memo from the ip-legal `/oss-review` skill organized?**

A: The template in Anthropic's claude-for-legal ip-legal plugin opens with the work-product header, then the review date, scope and deployment model. Next comes a two-sentence bottom line answering whether this can ship and what has to happen first, along with the number of packages reviewed, counts by license classification and by severity, and the approver named in the practice profile. Top-of-memo flags follow, then per-package blocks grouped by severity. The memo continues with a jurisdiction note and an outbound check if one applies. Approval routing, drawn from the practice profile, states who approves and what triggers automatic escalation.